# Scenario: an order-status assistant on Claude Sonnet 5 with thinking off

An online shop runs a chat assistant on Claude Sonnet 5 through the Claude API. The assistant has one tool for order lookups and another for shipping lookups. Adaptive thinking is on by default for this model, and the team turns it off with this request field:

```text
thinking: {type: "disabled"}
```

The first system prompt says only: "Look up the order before answering order questions." Testing reveals two gaps.

**Gap one: too few tool calls.** Disabling thinking makes Claude Sonnet 5 less likely to reach for tools or to consider searching. An application that needs tool calls in this mode should put an explicit nudge in its system prompt. The nudge should cover when to use each tool and how to use it properly, and a clearly stated reason belongs there as well.

**Gap two: the rule stays with orders.** Claude Sonnet 5 reads prompts literally and explicitly, most of all at lower effort levels. It does not quietly extend an instruction about one item to a different item, and it does not infer requests that nobody made. A rule about order questions therefore cannot be counted on to cover shipping questions. The scope has to be written out.

The revised prompt addresses both gaps:

```text
Order and shipping data change constantly, so never answer from earlier messages alone.
For order questions, call the order lookup tool with the customer's order number.
For shipping questions, call the shipping lookup tool with the tracking number.
Apply this to every question in the conversation, not just the first one.
```